**Why one merged pull request is not enough to advance in MCP**

A single merged pull request or accepted contribution meets only one of the conditions for moving up from Contributor in the Model Context Protocol (MCP) project. The candidate also needs multiple contributions, whether code, documentation, community work or a mix, and steady involvement over at least 2-3 months. The GitHub account must have two-factor authentication turned on, and 7 days must pass without any current holder of the role objecting. Together with sponsorship, these conditions lead to Member status in SEP-2148, the MCP Contributor Ladder (Final, created 2026-01-15). Actual promotion may take longer than the stated minimum.